A small outdoor-gear retailer keeps thousands of product write-ups in a Pinecone vector database. Its one developer, Marta, has been pasting a handful of descriptions into prompts by hand whenever a colleague wants Claude to answer a question about the catalog. She wants Claude to draw on the stored data without the copying.

The technique that fits is retrieval-augmented generation (RAG): the program retrieves relevant information from the database, and Claude answers using what was retrieved. The Claude Cookbook has a worked Python example, "Retrieval-augmented generation using Pinecone," written by Alex Albert and published on February 18, 2024. It demonstrates how to connect Claude with data in a Pinecone vector database for RAG and semantic search, meaning search that returns texts similar in meaning to the question. Marta can follow it as a template for her own catalog.